# Troubleshooting: sharing problems in Claude Science

**A chat in which Claude ran code can't be shared (Team and Enterprise plans).**
Three settings in **Organization settings > Data and privacy** must all be on: **Share chats**, **Share chats that use connectors**, and **Share cloud sessions**. The connector setting is needed even when the chat used no connector.

**Sharing works internally but not with someone outside the organization (Team and Enterprise plans).**
A fourth setting on the same page, **Share chats externally**, has to be on as well. Its default is off.

**A teammate opens the shared chat but gets no interactive viewers.**
The viewers for figures, tables, protein structures, and other results are for teammates in your Team or Enterprise organization, working on a computer. Check that **Artifacts** is on in **Organization settings > Artifacts** and that the organization makes the **Claude Science** plugin available to the teammate. Adding the plugin to their own account isn't required.

**A result has no Share button above it.**
You can normally share a single result by link, from the chat on a computer, but some result types lack the button. SVG figures are among them. So are PDFs made with LaTeX when you are on an individual plan.

**A Project coordinator switch appears while creating a project for the lab.**
Turn it off. Claude Science doesn't yet work with **Project coordinator** in shared projects. After the project exists, open it and select **Share** so that teammates can begin their own Claude Science chats from its files and instructions. Project sharing is a Team and Enterprise plan feature.